**Will my sandbox's Claude API calls keep working after mid-December 2026?**

*A script in our `limited` Claude Managed Agents sandbox calls the Claude API without trouble today. Someone mentioned a date.*

The date is December 14, 2026, and some calls may be affected. Code in a `limited` sandbox, one whose outbound traffic is confined to permitted hosts, can call the Claude API when `allowed_hosts` lets it reach `api.anthropic.com`. Reaching the host doesn't guarantee acceptance: the API rejects some calls depending on what the call does and which organization owns its key. Before December 14, 2026, fewer calls are rejected, so success ahead of that date doesn't prove success after it. Separately, do not give the agent a Claude API key or access token in any environment, even in a vault. Managed Agents is in beta.